A lasting `503` on a repositories request to the Claude Tag API (beta, Claude Enterprise organizations only) calls for a look at GitHub. Check that none of the GitHub organizations in the Claude Tag Bundle blocks Claude's GitHub App, for example through an IP allowlist. The other cause to rule out is the organization storing its data outside the US, which the Anthropic account team can confirm. If neither applies, contact support.